**Choosing a Verification Portal link by platform**

Before sending a user profile's end customer a link to the Verification Portal, check which platform the integration runs on. If it runs on Claude Platform on AWS, call the beta User Profiles API endpoint `POST /v1/user_profiles/{user_profile_id}/enrollment_url`, which gives back an enrollment URL. If it runs on the Claude API, skip that endpoint and create an action URL instead.